Whether a command-line call to Claude on Amazon Bedrock can go through the CLI depends on the endpoint it targets. A call to `bedrock-runtime` can. A call to `bedrock-mantle` should be sent with cURL, whose `--aws-sigv4` option signs the request, or with an SDK client such as Python's `AnthropicBedrockMantle`. The tool to leave aside for `bedrock-mantle` is `ant`, since it signs no requests for that endpoint.